**Smaller additions in Anthropic TypeScript SDK 1.18.0**

`user_profile_ids` is a filter for listing workspaces that version 1.18.0 of the Anthropic TypeScript SDK introduced on 2026-12-07. Three other small changes shipped with it. Organization skills analytics gained `plugin_id`, workspaces gained the error code `storage_capacity_reached`, and the eligibility list methods of the beta user profiles resource gained typed errors.